**The agent talks but its command hangs**

A developer is making an agent that cleans up spreadsheet exports for a school's lunch program. The agent answers him in chat and begins a shell command, but the command never completes.

He runs self-hosted Claude Managed Agents as a Docker Compose stack, where workers run each session in a sandbox container of its own and tool calls execute in that container. A reply followed by a tool call that never finishes points to no worker polling the session's environment, which this stack names `compose-sandbox`.

The workers' log is under the `sandbox` service:

```bash
docker compose logs sandbox
```

One thing to look for is an exit message naming `CMA_DOCKER_SOCKET`, which comes from a worker that can't reach the Docker daemon's socket. If the workers turn out to be running, all 10 of them may be taken by other sessions.